The internal dashboard for a real-estate listing writer claims that one short agent run cost $187. The developer had printed the cost value with a dollar sign in front of it.

Claude Managed Agents (beta on the Claude API and Claude Platform on AWS) reports a session's cost in `usage.list_cost`, and the unit is cents:

```json
{
  "list_cost": {
    "amount": "187",
    "currency": "USD"
  }
}
```

`amount` is a whole number of cents held in a string, and `currency` gives the currency code. This value means $1.87. The fix is to parse the string as an integer and divide by 100 before displaying dollars.

Two other properties matter for the dashboard's label. The figure is cumulative for the whole session, and it prices the session's consumption at public list rates. The latest total is available by fetching the session after it goes idle.